**Our users sometimes answer the agent right away and sometimes wander off for a while. How long does the cache stay useful in a Managed Agents session?**

By default, five minutes. Cache entries in a Claude Managed Agents session (beta) use a 5-minute TTL (time to live), so back-to-back turns inside that window benefit from cache reads, which reduce per-token cost. Your quick responders are the ones who fall within it.

To see cache writes, look at `usage.cache_creation` on the session, which splits cache-creation tokens by lifetime:

```json
"cache_creation": {
  "ephemeral_5m_input_tokens": 2000,
  "ephemeral_1h_input_tokens": 0
}
```

Tokens served from the cache appear separately, in `usage.cache_read_input_tokens`.